Late in an on-call shift, Esteban wants to check one stored credential from a terminal without writing a script. He has an API key, a vault ID and a credential ID already exported as shell variables.

A single curl command against the Claude API's beta Retrieve a Credential endpoint does the job:

```bash
curl https://api.anthropic.com/v1/vaults/$VAULT_ID/credentials/$CREDENTIAL_ID \
    -H 'anthropic-version: 2026-10-21' \
    -H 'anthropic-beta: managed-agents-2026-04-01' \
    -H "Authorization: Bearer $ANTHROPIC_API_KEY"
```

`$VAULT_ID` identifies the vault holding the credential, and `$CREDENTIAL_ID` identifies the credential itself. The API key travels as a bearer token in the `Authorization` header. A successful call answers with status 200 and a `BetaManagedAgentsCredential` object in JSON. Esteban will see descriptive fields such as `display_name` and `updated_at`, but no secret, since sensitive fields are never returned.